Every afternoon a quality lab technician at a dairy finishes a set of sample tests, and the numbers end up in a file on her desk computer. She wants them stored alongside the rest of the plant's time-based data.

The write-values skill of the Timebase Historian plugin for Claude does this. It writes time-series values into existing tags in the Timebase Historian, a time series historian for industrial data. The kinds of values it names are manual readings, lab results, values from a file or a calculation, and test data, so her results qualify both as lab results and as values from a file.

One condition matters: write-values puts values into tags that already exist. If no tag has been set up for one of her tests, the plugin's manage-tags skill is the one that adds new tags.